**My JSON is well formed and includes `model`, `max_tokens` and `messages`, yet the Claude API still returns 400. I recently raised `max_tokens` a lot and added a tool. Related?**

Either change could be responsible. The Claude API validates parameters as well as structure, and it returns 400 `invalid_request_error` when `max_tokens` is higher than the model's limit. An invalid tool definition schema triggers a 400 validation error too.

Read the error message first, then test the two changes separately. Bring `max_tokens` within the limit of the model you're calling, and review the schema in the new tool's definition. A 400 is not retryable, so the request has to change.